**My Managed Agents session carried on without the PDF I linked earlier**

*No crash, the agent just no longer has it. Our admin disabled **Allow images and PDFs by URL** after I'd sent the link, so I figured mine was grandfathered in.*

It wasn't. While that Claude Console setting is off, a Claude Managed Agents session proceeds without every image or PDF that has a `url` source, and files sent before the switch are dropped too.

Asking the admin to re-enable the setting won't restore the PDF by itself, since dropped files aren't returned to the agent. You have to send the PDF again in a new message. Base64-encoded and `file_id` sources continue to work while the setting is off.